`slack_search_public` is the tool that the Slack plugin's `find-discussions` command, in Anthropic's knowledge-work-plugins repository, tells Claude to use when looking for messages that match a topic. The first attempt phrases the topic as a natural language question, which is meant to produce semantic results. A second search is conditional: if those semantic results are sparse, Claude follows up with a keyword search built from key terms in the topic.